Using your own server certificate with a Claude Enterprise MCP tunnel on Docker Compose may mean you deleted the `setup` service, in which case only `tunnel-client` needs the network forward proxy's address, placed in its existing `environment` key. When `setup` is still present, give it a new key as well:

```yaml
environment:
  HTTPS_PROXY: http://proxy.example.corp:3128
```

Both edits are made in `docker-compose.yaml`.